**Q: Minimum Claude Desktop version for sensitivity label blocking?**

There are two thresholds for the local Microsoft 365 connector. Files are checked against your Microsoft Purview sensitivity label list starting with Claude Desktop 2.37337.1, and email starting with 5.1231.0. Versions before 2.37337.1 ignore the list, so those devices block nothing by label. A device that has reached 2.37337.1 but not 5.1231.0 checks files and not email. Update Claude Desktop first, then set up the list. When you plan the rollout, allow for devices on the `staggered` release channel, which get releases later.